An estimate of how much prompt caching or batch processing could save on the Claude API is only as good as the rates fed into it. Such an upper-bound estimate is called a savings ceiling, and a stale rate makes it wrong. Cache write rates and the batch discount may have moved since a developer last noted them. The place to check these pricing multipliers, ahead of the arithmetic, is the current version of Anthropic's Pricing page.